Jonas has spent months customizing Claude Code on his laptop, with skills, custom commands and several MCP servers. Now a tiny script that asks one question through `claude -p`, Claude Code's non-interactive mode, feels slow to start, even though the question needs none of that setup.

By default, `claude -p` discovers and loads the same things an interactive session would, including anything configured in the working directory or in `~/.claude`. The `--bare` flag reduces startup time by skipping that auto-discovery. It skips hooks, skills, custom commands, subagents, MCP servers, auto memory and CLAUDE.md.

Jonas changes his script to:

```bash
claude --bare -p "Summarize README.md" --allowedTools "Read"
```

Bare mode doesn't use his subscription login, so he sets `ANTHROPIC_API_KEY` in the environment before running it.